Lena, a nurse shopping for a new TV, watched her brother have Claude read several store pages and assemble a comparison table. She wants the same help and asks him what she needs to get started.

The product he used is Claude in Chrome, a browser extension that lets Claude read and work in browser tabs. It is available to all paid plan subscribers, so Lena needs a paid plan, and she has to install the extension before she can use it.

With the extension installed, she either describes the TVs she is considering or opens a few of their product pages in separate tabs. She logs into Google Docs, where Claude drafts the comparison, and asks Claude to build it.